# The ChartMogul plugin for Claude

ChartMogul appears in the Claude marketplace as a plugin, summarized in one line: "Analyze subscribers, recurring revenue, and churn." The plugin is built around an MCP (Model Context Protocol) server, a component that exposes an outside service's data and tools to an AI assistant. The listing states that this server gives AI assistants secure access to a company's subscription analytics and customer data, and it offers an "Add to Claude" button.

Users put their questions in natural language. According to the listing, the subjects open to this kind of analysis are MRR, ARR, churn, retention, cohorts, subscriptions, revenue trends and customer activity. MRR and ARR are measures of recurring revenue, churn refers to subscribers or revenue lost, and a cohort is a group of customers tracked together over time.

The intended users are founders along with go-to-market, product and finance teams. For them, the listing describes five kinds of work: investigating business performance, identifying growth opportunities, uncovering churn drivers, exploring customer relationships and answering complex questions about a SaaS (software as a service) business. Its stated aim is to turn "ChartMogul data into actionable insights and faster decisions."

Among the tools the plugin includes, four carry benchmarking in their names: `benchmarks`, `benchmarks_metadata`, `benchmarks_segmented` and `account_retention_for_benchmarks`. The last of these joins benchmarking to retention, one of the subjects the listing names for natural-language analysis. The marketplace page gives these tools by name only, without a description of what each one returns.